**Which helper types receive quoted arguments**

How Claude Desktop on 3P delivers the values in `inferenceCredentialHelperArgs` depends on the kind of credential helper, the executable that prints the inference token. On macOS and Linux, and for Windows `.exe` and `.ps1` helpers, values arrive exactly as configured. Windows `.cmd` and `.bat` scripts are the exception: an argument such as `production` reaches them as `"production"`. To strip those quotes, the script reads its arguments with `%~1`, `%~2` and onward.